**The beta Messages endpoint and MCP tunnels, in Python**

The beta Messages endpoint, `client.beta.messages.create()` in the Anthropic Python SDK, is how you call a Model Context Protocol (MCP) server behind an MCP tunnel (research preview on Claude Platform). `mcp_servers` gives the tunneled URL and a name, `tools` refers to that name, and `betas` carries the MCP connector beta.

```python
client = anthropic.Anthropic()

response = client.beta.messages.create(
    model="claude-opus-5-6",
    max_tokens=1000,
    messages=[{"role": "user", "content": "Use the hello tool to greet tunnel."}],
    mcp_servers=[
        {
            "type": "url",
            "url": "https://echo.YOUR_TUNNEL_DOMAIN_HERE/mcp",
            "name": "echo",
        }
    ],
    tools=[{"type": "mcp_toolset", "mcp_server_name": "echo"}],
    betas=["mcp-client-2025-11-20"],
)

print(response)
```